Tomás runs product for an online furniture marketplace, and two requests sit on his desk. The storefront team wants an AI helper that works on behalf of the people buying sofas and tables. The operations team wants one that works on behalf of the business itself. He wonders whether he needs two unrelated starting points.

Anthropic's commerce agents blueprint, announced on Sep 2, 2026, covers both cases. It is a working reference for building commerce agents with Claude, and it includes two kinds of agent, which differ in whom they act for. The shopping agent acts for the customer, which matches the storefront team's request. The merchant agent acts for the store, which matches what operations asked for. Tomás can point both teams to the same blueprint and have each one start from the agent on its side of the sale.